**Interleaved thinking covers client tools and server tools**

Interleaved thinking applies to both kinds of tools in the Claude API: client tools and server tools. Its effect is on where thinking blocks appear in a tool loop. With server tools, a single response can contain thinking blocks between its calls. Chaining is a separate matter, because Claude can chain tool calls whether interleaved thinking is in effect or not.